**Q: I've used `${user_config.api_token}` happily in my Claude Code plugin's MCP server config. I pasted the same thing into a hook's command string and got an error. Is that a bug?**

It's deliberate. `${user_config.*}` references insert a saved `userConfig` value, and three fields reject them: shell-form hook commands, monitor commands, and MCP `headersHelper`. A component that uses such a reference in one of those fields fails with an error instead of running.

All three fields are passed to a shell. If Claude Code substituted the user's value into the string first, the shell would re-parse that value. For a hook, you can use exec form with `args` or read `CLAUDE_PLUGIN_OPTION_<KEY>` from the environment. Monitor and `headersHelper` scripts have to obtain the value on their own.